**With the compaction beta on, what exactly goes back into `params` after Claude answers? Rust SDK.**

The whole response message. With the Claude API's compaction beta (`compact-2026-01-12`), a response can carry compaction blocks, and passing the message itself to `add_message` keeps them in the conversation:

```rust
let message = client.beta().messages().create(&params).await?;
println!("{}", message.text());
params = params.add_message(message);
params = params.add_message(BetaMessageParam::user("What comes next?"));
```

Declare `params` with `let mut` so you can reassign it; it is the beta `MessageCreateParams` from `anthropic::types::beta::messages`. `message.text()` is fine for printing, but a history entry built from that text alone loses the compaction blocks. The usual rule for continuing a conversation also applies: don't add a reply that is empty, refused or cut off in a tool call.